**Questions and answers: testing and review in Superpowers**

*What is Superpowers, and how many installs did it have?*
Superpowers is a skills plugin for Claude Code. Its page in the Claude marketplace displayed 1,009,371 installs.

*What does it require of tests?*
For test-driven development (TDD), the plugin enforces "red-green-refactor" cycles, under which the implementation may be written only after the tests have failed.

*Do TDD principles apply only to program code?*
No. Superpowers contains a writing-skills module that carries those principles over to documentation. The module teaches users two things about new skills: how to author them and how to test them.

*What evaluates an implementation?*
A code-reviewer agent is included in the framework. It checks implementations against plans, against coding standards and against architectural principles.

*How do the writing-skills module and the code-reviewer agent differ?*
They address different objects. The writing-skills module deals with new skills, and it teaches a user to write and test them through TDD principles applied to documentation. The code-reviewer agent deals with implementations, and its role is evaluation against its three references. A user who wants to create a skill looks to the module, while a user who wants to know whether an implementation matches its plan looks to the agent.